**Isn't a deployment just a timer pointing at an agent?**

*I figured a scheduled deployment in Claude Managed Agents only stores a cron string, and that things like memory stores or repos get wired up somewhere else.*

A deployment holds more than the timer. In the Managed Agents beta (header `managed-agents-2026-04-01`), it bundles everything a session needs: the agent, the environment, and optionally files, GitHub repositories, memory stores and vaults. It then adds two pieces that make the work recur. The `schedule` says when to fire, and the `initial_events` are the events that kick off each run. Each firing creates a session, and the deployment already carries what that session needs. One limit applies: files and GitHub repositories need a cloud environment.